Storage is tight on the Model Context Protocol (MCP) server that Yusuf operates. A client asks for a finished job's results to be kept for 60 seconds, and he can afford only 30.

The `keepAlive` rules of SEP-1686 (Tasks, created 2025-10-20) allow the shorter period. A task wraps a request for later retrieval, and `keepAlive` is the time in milliseconds that results stay available after completion. The receiver, Yusuf's server, may override the requested value, but its `tasks/get` responses must state the actual duration, or `null` for unlimited. After a request for `60000`, his `result` therefore includes:

```json
"keepAlive": 30000
```

Once the task is `completed`, `failed` or `cancelled` and that duration has elapsed, the server may delete the task and its results.

SEP-1686 preserves the experimental feature of the `2025-11-25` specification. The draft specification moves tasks into the `io.modelcontextprotocol/tasks` extension (SEP-2663).